A write-up of a client's situation can mischaracterize what the client said, so a law school clinic student has three jobs after receiving one from Claude: read it, fix whatever is described wrongly, and build the case analysis on top of it. The client-intake skill in Anthropic's claude-for-legal legal-clinic plugin is designed around those steps. Producing a final document is among the things it does not do, and it treats its intake summary as the place where the student begins.